# Lecture notes: the bridge and the field in Agent Skill writing

Authors of Agent Skills, the `SKILL.md` instructions that Claude loads when relevant, must choose how tightly to direct Claude. This choice is called the degree of freedom, and it should follow the task's fragility and variability. Today's lecture covers the two extremes through an image of Claude as a robot exploring a path.

**Terrain one: the open field.** There are no hazards and many paths lead to success, so the author points in a general direction and trusts Claude to pick the best route. This is high freedom, expressed as text-based instructions. Use it when:

- multiple approaches are valid,
- decisions depend on context, or
- heuristics guide the approach.

A "Code review process" is the standard illustration. Its four steps ask Claude to analyze code structure and organization, check for potential bugs or edge cases, suggest readability and maintainability improvements, and verify adherence to project conventions. It contains no commands.

**Terrain two: the narrow bridge.** Cliffs fall away on both sides and only one way forward is safe, so the author supplies specific guardrails and exact instructions. This is low freedom, expressed as a specific script with few or no parameters. Use it when:

- operations are fragile and error-prone,
- consistency is critical, or
- a specific sequence must be followed.

A "Database migration" passage illustrates it. It says "Run exactly this script", gives the command below, and ends with "Do not modify the command or add additional flags."

```bash
python scripts/migrate.py --verify --backup
```

**Discussion question.** Why is the review a field and the migration a bridge? In a review, context determines the best approach, whereas the migration must run in exact sequence.